Comparables, in the quote-build skill of Claude for Manufacturing, are similar jobs that the plant made earlier at a known price. The skill regards them as the fastest sanity check an estimator has and sums the idea up as "we made something like this last year for $X." Claude searches for them in a set order, beginning with the same part number and then moving to similar parts by material, process and size.